A sales operations analyst named Hana built a pipeline dashboard from the company CRM. The regional managers she wanted to show it to have no login for that CRM, and she wondered whether they could still see the numbers when they opened her dashboard.

Live sharing in Claude Data is the feature for this case. When Hana shares a dashboard with live sharing, people in her organization who open it see results from her connections, even if they don't have access to the data source behind it. The scope is limited: live sharing covers just the queries the dashboard needs. The managers therefore see the pipeline figures that Hana's dashboard displays. Whether the feature is active depends on the plan. It is on by default on Team plans and off by default on Enterprise plans, and admins control it in Organization settings > Artifacts.